**Keeping a record of each revision**

Dr. Hana Novak teaches introductory programming and wants to show her class how an automatically revised solution changed from draft to draft. Her own script prints only the final answer, so the earlier versions and the reasoning behind them are lost.

The Python `loop` function in the Claude Cookbook's evaluator-optimizer recipe (December 2024), which alternates a generating LLM call and an evaluating one, keeps two lists. `memory` stores each generated result so it can be fed back to the generator on a retry. `chain_of_thought` stores one dict per attempt, holding the generator's thoughts and its result:

```python
memory.append(result)
chain_of_thought.append({"thoughts": thoughts, "result": result})
```

When the evaluator outputs PASS, `loop` returns the final result together with `chain_of_thought`; `memory` is not returned. Hana can capture the history for her lecture like this:

```python
result, chain_of_thought = loop(task, evaluator_prompt, generator_prompt)
```